A hook script that handles configuration changes in Claude Code needs to know what kind of configuration changed and which file was edited. The kind arrives in a field called `source`, with a value such as `"project_settings"`. The location of the modified file arrives in `file_path`, which is optional, so the script shouldn't assume that it is present. Claude Code sends both to `ConfigChange` hooks alongside the common input fields, such as `session_id` and `cwd`.